**A colleague told me the Signeasy plugin for Claude has separate tools for "waiting on me" and "waiting on them." Is that accurate, and what else covers signing status?**

Your colleague is right. The Signeasy plugin's Claude marketplace listing names `signeasy_pending_for_me` and `signeasy_pending_for_others` as two distinct tools. Four more tools also deal with signing status. Three of them are list tools, one for each state in their names: `signeasy_list_pending`, `signeasy_list_signed` and `signeasy_list_expired`. The fourth is `signeasy_get_pending_details`. Together, these six make up the plugin's signing-status tools.